# How the MCP Transports Working Group measures success

The charter of the Model Context Protocol (MCP) Transports Working Group, whose initial version was dated 2026-08-23, sets three success criteria for the group's work. A transport binding, in this setting, is the part of MCP that concerns framing, delivery, connection lifecycle and similar behavior of a given transport.

The first criterion is about consistency. Protocol behavior that has been adopted as transport-agnostic, meaning independent of any one transport, must stay consistent from one transport to another. Bindings may still differ from each other, but each binding-specific difference has to be explicit, and it has to be validated by implementation evidence and by the conformance scenarios that apply. The group contributes such scenarios to the Conformance Testing project, whose maintainers own the conformance suite.

The second criterion concerns the official MCP SDKs, which implement transport changes. When a transport change affects those SDKs, success means that it was coordinated with the SDK Working Group and that it comes with clear implementation guidance.

The third criterion is public traceability. Decisions, the status of each proposal and the rationale supporting them remain publicly discoverable. They can sit inside the working group repository, `modelcontextprotocol/transports-wg` on GitHub, or be linked from it.

Each criterion looks at a different object: the first at protocol behavior across transports, the second at the path from a change to SDK code, and the third at the record of what the group decided and why.